# Comparison: What "project" Meant in Claude Code 0.2.49 and 0.2.50

Claude Code, Anthropic's terminal coding tool, gave named scopes to its MCP servers, and the word "project" named two different scopes within two consecutive releases.

Version 0.2.49 renamed the scopes that already existed. Version 0.2.50 then introduced a new scope that reused one of the retired names.

| Scope name | Before 0.2.49 | In 0.2.49 | From 0.2.50 |
|---|---|---|---|
| "project" | The earlier scope of that name | Renamed to "local" | A new scope based on `.mcp.json` files |
| "global" | The earlier scope of that name | Renamed to "user" | Called "user" |

A note written before 0.2.49 that mentions the "project" scope therefore refers to what 0.2.49 called "local". The "project" scope of 0.2.50 was a separate addition: it allowed users to add MCP servers to `.mcp.json` files and commit those files to their repository.

An earlier release had also turned files into Claude Code features. Custom slash commands came in 0.2.31, when Markdown files in `.claude/commands/` directories began appearing as slash commands that insert prompts into the conversation. The two mechanisms differed in location, content and result:

| | Custom slash commands | MCP "project" scope |
|---|---|---|
| Release | 0.2.31 | 0.2.50 |
| Location | `.claude/commands/` directories | `.mcp.json` files |
| Content | Prompts in Markdown files | MCP servers |
| Result | A slash command that inserts a prompt | Server entries that can be committed to the repository |